**I've been told the trick for quick replies from Fable models is a prompt sentence telling them to skip deliberation. Still good advice?**

That depends on the version. Claude Fable 5.1 usually follows a line such as "answer directly without deliberating." Claude Fable 5.2 behaves differently: in Anthropic's testing, that kind of line didn't stop it from thinking at `medium` effort and above. Its default effort is `high`, which falls in that range.

On Claude Fable 5.2, delete those lines and lower the effort level. Effort is the parameter that controls how deeply the model thinks. Switching thinking off isn't an alternative, because adaptive thinking is always on for this model and `thinking: {type: "disabled"}` returns a 400 error.